A wedding-seating planner is being rebuilt as an agent on Claude Managed Agents. In the old version, each request told Claude how many tokens to spend reasoning about family feuds and table sizes, and the developer wants to carry that number over.

The number has no place to go. It belongs to extended thinking, the legacy setting `thinking.type: "enabled"` with `budget_tokens`, which can be set only on the Messages API and is not available in Managed Agents.

What the agent does instead depends on its model. With a Claude 4.5 model, Managed Agents turns on manual (budget-based) thinking on its own, using a fixed budget that the developer cannot change. With a newer model, it uses adaptive thinking. The developer drops the budget from the agent's design and sets effort on the agent's model instead.